**Questions and answers: reaching `dontAsk` and `bypassPermissions` in the Claude Code CLI**

*I keep pressing `Shift+Tab` and never see `dontAsk`. Why?*
That key cycles permission modes, but `dontAsk` is never among them. Set it at startup with `--permission-mode dontAsk`. The mode denies anything that would otherwise prompt, although an installed mod can still approve some of those calls.

*Does that flag work in a script?*
Yes. `--permission-mode` sets the mode for the one session being launched, as in `claude --permission-mode plan`, and it combines with `-p` for non-interactive runs. To approve specific calls beforehand, add allow rules with `--allowedTools`. Agent SDK programs use the SDK's allowed-tools option for the same purpose.

```bash
claude -p "run the test suite" --permission-mode dontAsk --allowedTools "Bash(npm test)" "Read"
```

*How does `bypassPermissions` get into the cycle?*
Start with one of `--permission-mode bypassPermissions`, `--dangerously-skip-permissions` or `--allow-dangerously-skip-permissions`, or set `permissions.defaultMode: "bypassPermissions"` in user, `--settings` or managed settings. Use the mode only in an isolated container or VM.

*Can I have it on hand without turning it on?*
`--allow-dangerously-skip-permissions` does that. It makes the mode selectable through `Shift+Tab` and leaves it inactive.

*Where does it sit relative to `auto`?*
Directly before it, at the end of the cycle. With both enabled, you step through `bypassPermissions` to reach `auto`. The `auto` entry shows up whenever auto mode is available, and cycling onto it asks for no confirmation.

*Can an organization forbid `bypassPermissions`?*
An administrator blocks it by setting `permissions.disableBypassPermissionsMode` to `"disable"` in managed settings.